**Does destroy delete both my Managed Agents environment and my agent?**

*In my head, `terraform destroy` means everything in the configuration gets deleted. Is that what happens to these two?*

The two resources are treated differently. With the Anthropic Terraform provider (beta), `terraform destroy` deletes the environment behind an `anthropic_beta_environment` resource, which is the place where the agent's tools run. For an `anthropic_beta_agent` resource, the bundle of model, system prompt and tools, destroy archives the agent instead of deleting it.

Neither outcome happens while deletion protection is on, and it is on by default. Add `deletion_protection = false` to both resource blocks and run `terraform apply` first; otherwise `terraform destroy` stops with an error.